**I figured Anthropic's two Python moderation samples shared identical parsing, so I was going to merge them into one helper. Anything to watch for?**

Look at the `categories` field, which the two functions read differently from Claude's parsed JSON (stored in `assessment`). The risk-scoring function, `assess_risk_level`, indexes it directly:

```python
violated_categories = assessment["categories"]
```

The binary function, `moderate_message`, reads it only after a violation and supplies an empty list as the fallback:

```python
contains_violation = assessment["violation"]
violated_categories = assessment.get("categories", []) if contains_violation else []
```

In practice, `assess_risk_level` relies on the key being present in every reply, and direct indexing raises a `KeyError` when it is missing. With `moderate_message`, you get `[]` both when there is no violation and when the key is absent. A merged helper has to choose one of these behaviors.